Claude use at DoorDash is "pretty much widespread across the org," co-founder Andy Fang told Anthropic's Boris Cherny on Office Hours. People either use Claude Code or use Claude models within other harnesses, meaning other tools that run the models. Fang said DoorDash was investing a lot more in automation so that the increased throughput would be as frictionless as possible. The investments he named were CI/CD (continuous integration and delivery) and AI code review agents built with Claude.